**"Auto-update to latest" on Azure deployments used by Claude Code**

"Auto-update to latest" is a version choice offered when you create an Azure deployment of a Claude model. For deployments that serve Claude Code on Microsoft Foundry, do not use it; select a specific model version instead. This goes together with pinning on the Claude Code side, where variables such as `ANTHROPIC_DEFAULT_OPUS_MODEL` are set to the deployment name. Specific versions should be pinned for every deployment of Claude Code on Foundry.